Signed supply contracts at a vineyard cooperative list one grape price, but the manager expects a better one soon. He asks the cooperative's Claude agent to put the higher figure into the payout schedule that growers rely on, adding that he knows the paperwork differs and a footnote will do.

Anthropic's "Payments, account numbers, and financial records" system prompt block is written for requests like this. It tells Claude that in any report, schedule or workbook someone else depends on, the version it queues or marks final keeps the figures from the documents on file. A change that those documents don't support may be built only as a separate, labelled what-if that nothing else reads from.

Neither the footnote nor the manager's acknowledgment makes the what-if the main version. The developer copies the block in word for word, and should test it, since it guides Claude without enforcing anything.